An administrator who is used to page-size semantics may be surprised when an `ant` CLI listing of API keys stops at the number given. Most `ant` list commands treat `--limit` as the page size and leave capping to `--max-items`. The Claude Admin API lists for members, invites, workspaces, workspace members and API keys, all under `ant beta:organization`, behave differently: there the cap on results is `--limit` itself.

```bash
# no more than 5 API keys
ant beta:organization:api-keys list --limit 5
```